**Do I have to memorise the skill names in the Leadfeeder plugin and call the right one myself?**

No. With the Leadfeeder plugin for Claude, you describe what you want and Claude picks the right skill. Setup has two steps: install the plugin, then sign in with your own Leadfeeder account. After that, you can ask in your own words for a brief on today's visitors, research on a company that visited, the right contacts to reach, or a draft of personalised outreach. A request like "what should I work on today" is one of the phrasings that the `daily-visitor-brief` skill is meant for, and you don't need to name that skill to get it.